A service company has dozens of technicians spread across several towns, and Deepak is the admin who looks after their software. Management wants the crews to reach their Techpool schedules and reports through Claude. Deepak's first question is practical: does he have to walk each technician through a separate setup, or can he do the job centrally?

The Claude marketplace listing for the Techpool plugin answers this in one line: "Your admin installs it once; every tech has it." By the listing's account, then, installation is a single task for the company's admin, and all technicians have the plugin afterward. For Deepak, that means one install on his side. What the technicians get is Techpool field service operations in Claude, including missions, schedules, field work reports and timesheets, delivered through the Techpool MCP connector.